To show each machine's figures where the machine sits, Claude for Manufacturing can draw OEE (overall equipment effectiveness), availability and downtime on a floor schematic. This happens only if a floor plan is on file or gets attached. Setup is a one-time step: an attached PDF or image is read a single time and not stored, and the resulting layout needs a person's confirmation. What persists is the `### Floor layout - <site>` section in the plant profile on the plant setup page. The feature is the floor view of the `daily-production-report` skill.